After a rebrand, Samuel's company renamed several GitHub repositories. His provisioning script still reads names from an old spreadsheet, and granting Claude access now fails with two different 400 errors.

The script calls Update Bundle Repositories, the beta Claude Tag API endpoint at `POST /v1/organizations/claude_tag/bundles/{bundle_id}/repositories`, which replaces the repositories a Bundle grants Claude write or read-only access to. Any entry that a list does not already hold must be available to the organization. The value of `error.details.error_code` tells Samuel which problem he has. `repository_renamed` means an added entry is a former name of a repository that is available to the organization, so he replaces it with the current name. `repository_not_available` means an added entry names nothing available to the organization, so he checks that entry against the repositories the organization has available.